**Duplicates, missing descriptions, and stalled scheduled tasks**

Projects or scheduled tasks listed twice, blank project descriptions, disconnected task folders, and lost session attachments in Claude Desktop on third-party (3P) can trace back to an automatic copy of earlier third-party sessions that ran on a version older than 5.11492.0. Fix them by hand: archive spare projects, delete spare scheduled tasks, retype descriptions, reconnect folders, and reattach files. All scheduled tasks from such a copy also hold for your approvals until you reset their permission mode.